`PreviousMessageID` is the member filled in when setting cache diagnostics in the Anthropic C# SDK for the Claude API. It goes inside the `Diagnostics` setting, with the capital `ID` spelled exactly as shown:

```csharp
Diagnostics = new() { PreviousMessageID = ... }
```

Two other key types belong to this feature, `CacheControlEphemeral` and `ContentBlockParam`. Cache diagnostics is non-beta and is used with `client.Messages.*` and the `Anthropic.Models.Messages` namespace.